`claude mcp add --web`, which adds a remote MCP server to claude.ai as a connector from Claude Code, can be stopped by organization policy. Three messages cover this:

- `Your organization manages this computer's MCP servers`: ask your administrator to add the server to the managed configuration.
- `Your MCP settings or your organization's policy don't allow`: check `deniedMcpServers` and `allowedMcpServers`, or ask your administrator.
- `turned off by your organization's connector settings`: ask an Owner for access to the connector.